# Controlling personal accounts after leaving Claude Enterprise

Personal accounts on the company domain and network are one item to handle as Claude Enterprise winds down and users settle into Claude Desktop on a third-party provider (Claude Desktop on 3P). One caution applies to organizations that deliver settings through the Enterprise Admin Console: their allowed list needs the new organization's ID. The features that provide this control are Tenant Restrictions and Restrict organization creation.